**Post-incident review: refusals during a security workshop**

*Setup.* A training company runs a programming tutor on the Claude Messages API. It uses server-side fallback (beta header `server-side-fallback-2026-07-01`), which has the API retry a refused request on another model in the same call. The requested model is Claude Opus 5.5, with Claude Opus 5 named as the fallback.

*What happened.* During a workshop on memory bugs, a safety classifier declined a larger share of requests than usual. Early students got answers from Claude Opus 5, slightly later than normal. As the room filled, students began seeing refusals.

*Findings.*

- The refusals came from capacity. Every attempt counts against the rate limits of the model that runs it, and when the fallback model has no room, the app receives the refusal. The team had planned limits for Claude Opus 5.5 only.
- The delay was expected. When the first model refuses before any output, the time to first byte includes that declined attempt.
- Spending moved between models. Attempts are billed separately, each at its own model's prices, so answers from Claude Opus 5 were charged at Claude Opus 5 prices.

*Actions.* Size the Claude Opus 5 limits for the refusal volume of a full workshop. Read `usage.iterations` to report tokens by model.

*Open question.* The team is considering a different primary model. Among Opus and Sonnet models, the feature's availability list covers Claude Opus 5.6, Claude Opus 5.5, Claude Opus 5, Claude Sonnet 5.6 and Claude Sonnet 5.5. Named fallbacks must be among the requested model's permitted fallback models, so that list needs rechecking after a change.